**Turn on artifacts or download: Claude Design projects under ZDR**

Some organizations have two paths for their standalone Claude Design projects: an owner enables artifacts so the projects can move to Claude, or artifacts stay disabled and people download the projects ahead of the site's closing date, December 14, 2026. This is the situation for organizations with zero data retention (ZDR) for Claude Code. Moved projects become artifacts, and artifacts fall outside what ZDR covers.